Portfolio exit readiness analysis is an example use of Claude's Databricks integration, set at an illustrative private equity firm. The user asks: "Which portfolio companies are ready for exit? Show valuation ranges and expected returns based on current market multiples." Claude might gather financials and market comparables through Genie, the Databricks interface that turns plain English into SQL, and run the firm's own Unity Catalog functions. It might then report a summary of exit-ready companies showing IRR (internal rate of return), MOIC (money-on-invested-capital), and valuation ranges based on current market multiples.